**Planning a first dashboard**

Diego manages engineering at a fintech startup. He has been asking developers in a weekly survey how much they use Claude Code, and he would prefer real numbers on sessions, output, and spend.

Claude Code's OpenTelemetry export, enabled with `CLAUDE_CODE_ENABLE_TELEMETRY=1` and a metrics exporter such as `OTEL_METRICS_EXPORTER=otlp`, provides eight metrics:

| Metric | Measures | Unit |
| - | - | - |
| `claude_code.session.count` | sessions started | none |
| `claude_code.lines_of_code.count` | lines modified | none |
| `claude_code.pull_request.count` | pull requests created | none |
| `claude_code.commit.count` | git commits created | none |
| `claude_code.code_edit_tool.decision` | code editing permission decisions | none |
| `claude_code.cost.usage` | session cost | USD |
| `claude_code.token.usage` | tokens used | tokens |
| `claude_code.active_time.total` | total active time | s |

Each one carries the standard attributes, labels such as `user.email` when available, which Diego can group by. The `USD`, `tokens`, and `s` units are dropped when `prometheus` is the only exporter.